Whether Anthropic or Google manages the offering, Claude Models on Google Cloud can return a response that follows a JSON schema included in the request, provided the model is a supported one. Developers who work through Microsoft Foundry have the same ability. In each of these three cases the support is marked stable, and the Claude feature providing it goes by the name structured outputs.